Both C++ developers and C#/.NET developers have a route to a custom Zoom video application on Windows. That claim comes from the `video-sdk/windows` skill in the partner-built Zoom plugin for Claude, which says "Build custom video applications with C++ or C#/.NET integration." The product it is describing is the Zoom Video SDK for Windows.